**Glossary: the status terms attached to self-hosted workers in Claude Managed Agents**

**Prebuilt self-hosted worker.** A worker from the `ant` CLI or from the Python, TypeScript or Go SDK that claims Claude Managed Agents work from a queue, so that sessions run in self-hosted sandboxes. These workers are in beta on every model.

**Managed Agents API.** The API that a prebuilt worker deployment uses. It is offered on the Claude API and on Claude Platform on AWS, and its status is Beta on both, with model coverage listed as "All models". Choosing a different model for an agent therefore does not take the workers out of beta.

**Beta header.** A header whose job is early access. It opens up experimental features and new model capabilities before they join the standard API. A deployment of prebuilt workers on either platform has to send `managed-agents-2026-04-01`.

**Session.** The resource whose tool calls a worker runs. A session is a stateful resource, which means that it holds data over time.

**Transcript.** The record of a session. Because the session is stateful, its transcript persists until you delete it.

**Zero data retention (ZDR).** A data handling status. Claude Managed Agents is marked "Not eligible" for it, and one case is excepted, namely self-hosted Managed Agents under Legacy ZDR.

**Legacy ZDR.** The arrangement named in that exception. It matters for Managed Agents when the deployment is self-hosted.